**MCP Apps and Claude's interactive connectors**

MCP Apps is the extension that Claude's interactive connectors run on. Interactive connectors can open a whole tool inside Claude where the connector supports it. In the changelog entry announcing that ability, Anthropic also said that support for more of the MCP Apps extension was in public preview for developers. The entry named app tools and embedded sites among the additions.